While creating a token to publish his game studio's Model Context Protocol (MCP) server, Owen ticks the boxes for repository access, assuming that the listing service has to look at the code.

He can clear them. A GitHub Personal Access Token (PAT) used to authenticate with the official MCP Registry needs no repository scopes, whether it is classic or fine-grained, because the registry never reads or writes the publisher's code.

For publishing under the studio's organization namespace, `io.github.<orgname>/*`, Owen must be an Owner, and the token must let the registry read that role. A classic PAT does so with the `read:org` scope, and a fine-grained PAT with Organization permissions → Members → Read-only. He then logs in with the `mcp-publisher` CLI:

```bash
mcp-publisher login github --token <YOUR_TOKEN>
```

The registry is currently in preview.